A company press release is the link for trial results in an asset-comps analysis when it is the only source for them. Published results point to the publication, and results posted on ClinicalTrials.gov point to that registry. When Claude refers to the trial itself, it makes the NCT number (the ClinicalTrials.gov identifier) a clickable link and adds the trial's name or acronym where one is available. These conventions are set by `asset-comps/references/04-writing-style.md`, the writing style guide in Anthropic's anthropics/life-sciences repository.